Streaming in `anthropic-sdk-go` picked up two additions in mid-2026: estimated token counts inside thinking block deltas, a beta called thinking-token-count that came with 1.45.0 on 2026-05-21, and handling of `system.message` events, which came with 1.52.0 on 2026-06-24. Cache diagnostics entered the Anthropic Go SDK as a beta on 2026-05-13 in release 1.43.0 and became generally available in 1.76.0 on 2026-09-28.